One invocation of `axt-verify run` works through the Access Transparency transparency log (beta) in order. It fetches the latest checkpoint, the log's signed commitment to its entries, and checks the signature and origin line. It proves the log only appended to the checkpoint saved last time. It then pages through Access Transparency events on the Compliance API Activity Feed, rebuilds their leaves (the log entries for those events), verifies inclusion proofs, and compares already verified events with its earlier record. Last, it writes the new checkpoint and its progress to the `--state` file for the next run.